Two Vertex projects can run the same harness and see different results from an edited conversation history. Take one that first called Claude in September 2026 and one that began in July 2026. The preserved-thinking 400 applies to the first, as its first use came on or after August 31, 2026, whereas the second may or may not get it. Bedrock accounts follow the same date. This holds for models apart from Claude Opus 5.6, Claude Sonnet 5.6, Claude Fable 5.2, Claude Mythos 5.2 and Claude Mythos 5.1, on requests that omit `prefix_mismatch_behavior`.